**Q: One of my claude.ai connectors shows `session token rejected` under `/mcp` in Claude Code. I went back to claude.ai and authorized the connector again, twice. Why is it still broken?**

You renewed the wrong credential. Two are involved: your Claude Code login, and the connector's own authorization in claude.ai. The `session token rejected` state concerns the first one. A request to the connector failed because claude.ai refused the token from your Claude Code login, so authorizing the connector again can't clear it.

The connector's detail view in `/mcp` spells out the remedy:

```text
claude.ai rejected the session token. Run /login, then reconnect.
```

Sign in again with `/login`, and after that reconnect the connector from `/mcp`.